While getting Claude ready for a fire department's training division, Captain Reyes tries to enable one of the listed applications, but its toggle won't respond. He reloads the page twice with the same result.

In the **Products** step of the Claude for Government organization setup wizard, a product that is not available still appears in the list, with its switch disabled and a note to contact Anthropic. The disabled switch is how the wizard shows that the product isn't available, so the action to take is the one in the note: contact Anthropic. As the organization owner, Reyes can turn on the products that are available and continue. The Products step is marked **Optional**, and the product switches can be changed later from the Config page.